`remove_tools()` on the Anthropic Python SDK tool runner (`inline-tools-2026-09-15` beta) accepts the tools themselves or their names. The tool stops being run straight away, so a call the model already made in the message you're handling gets the same "not found" error result as a call to an unknown tool. Passing the tool to `add_tools()` again brings it back. For a server tool, which the API runs, removal only tells the model. Here `find_free_slots` is a `@beta_tool` function.

```py
runner.remove_tools(find_free_slots)  # or by name: "find_free_slots"
```